# Questions about refused sign-ins on the Claude apps gateway

**A developer's browser shows "Sign-in could not be completed" at `/oauth/callback`, and the terminal prints `Sign-in was denied in the browser.` Where is the reason?**
The gateway refused the sign-in while handling the callback from the identity provider (IdP). Its reason follows `token exchange failed` in the gateway log and is also in the `session.mint` audit event. If it reads `user is not a member of an allowed group`, add the developer to a group listed in `oidc.allowed_groups`.

**What else leads to that page?**
A rejected email domain, failed validation of the id_token (the identity token the IdP returns), or an `email_verified` claim that is explicitly `false`. Check `allowed_email_domains` and confirm the IdP returns a verified `email`. When the IdP uses another claim name for email, set `oidc.email_claim`.

**Can the gateway accept `email_verified: false`?**
No. It always rejects that value and has no override, so verification has to be fixed at the IdP.

**Why does one deployment log `id_token missing email claim` while another tolerates a missing email?**
That rejection fires only with `allowed_email_domains` set. Without the setting, the gateway mints a session that has no email.

**How is the missing claim fixed?**
Have the IdP put `email` in the id_token. Okta takes it in a custom authorization server's ID-token claims, Entra as an optional claim on the app registration, and PingFederate through an OpenID Connect Policy that emits it. For an IdP that provides `email` only at its userinfo endpoint, such as the Okta org authorization server, set `oidc.userinfo_fallback: true`.